**Four mistaken assumptions about dreams**

Dreams, a research preview feature of Claude Managed Agents, are asynchronous jobs that read a memory store plus past sessions and write a reorganized output store. Each belief below sounds reasonable and is wrong.

*"The platform protects my inputs while the job is active."* Nothing blocks those deletions. During `pending` and `running`, the 400 guard rejects only an attempt to archive the dream itself. Archiving or deleting the input memory store after the dream was created makes the dream fail with `input_memory_store_unavailable`, and deleting an input session makes it fail with `input_session_unavailable`.

*"The result overwrites my original memory."* A dream neither edits nor deletes its inputs. A `completed` dream leaves an ordinary memory store in your workspace, which you can review in the Claude Console or with the Memory Stores API. If the result disappoints, delete or archive that output store.

*"An archived dream is gone."* It merely drops out of default list responses, and fetching it by ID still works. To bring archived dreams back into a listing, set `include_archived` to `true` (`includeArchived` in Java and PHP, `IncludeArchived` in C# and Go).

*"Cancel is harmless at any point."* That holds for some states only. Canceling a dream that is already `canceled` does nothing and is idempotent, as is archiving a dream that is already archived. A cancel sent to a `completed` or `failed` dream, however, comes back as 400.